**`transport: "policy-only"` in `managedMcpServers` (Claude Desktop)**

`policy-only` is a `transport` value for `managedMcpServers` entries, added in Claude Desktop v2.110.0 (2026-09-15). Such an entry sets `toolPolicy` for an MCP (Model Context Protocol) server that an installed plugin provides, matched by `name`, and the app connects to or launches nothing for it. For that server it takes precedence over `orgPluginSettings` in Chat, Cowork and Code. Earlier releases drop the entry, list it under Configuration parse errors in the diagnostic report, and apply `orgPluginSettings`, which should therefore keep the same permissions. They also can't read a list made only of `policy-only` entries, so don't deploy one until every device has updated.